**Q: To cut latency, I want my MCP host to download every skill file as soon as it connects. And surely it has to fetch the files before asking the user to approve a skill?**

Neither holds under the MCP Skills extension (`io.modelcontextprotocol/skills`). Hosts MUST NOT retrieve skill files ahead of need, and the prohibition explicitly covers connection, listing, and approval.

Approval works without downloading anything because it binds to the manifest, the list in a skill entry that gives each file's URI, SHA-256 digest, and byte size. The user approves the skill and its manifest, and the host calls `resources/read` later, when `SKILL.md` or a supporting file is needed.